**`managed-mcp.json` on a self-hosted runner host**

`managed-mcp.json` is Claude Code's enterprise-scope managed MCP file, found at `/etc/claude-code/managed-mcp.json` on Linux runner hosts and `/Library/Application Support/ClaudeCode/managed-mcp.json` on macOS hosts. When it is present, Claude Code loads its servers and skips the MCP servers that Anthropic's control plane delivers, claude.ai connectors included, apart from a few exceptions. A warning on the session child's stderr shows which were skipped, and the runner records that output at the `debug` log level. Self-hosted environments are in public beta on Team and Enterprise plans.